Retrying in the hope that a session will finish provisioning only makes sense for one of the two session kinds in the Claude Compliance API. Cloud-run remote sessions answer with 404 while they are `pending` and become readable once started. Sessions on users' machines skip provisioning entirely, so there is no startup delay to wait out when the API responds with `Local session not found.`